A build is still in progress, and Claude has just told the user something and stopped without calling any tool. A developer on the Claude Messages API might read this as the task being dropped, but the end of the turn doesn't end the work. When the build completes, the application opens a new `user` message and puts the build's `tool_result` in it. This is expected behavior for async tools, where the build call was first answered with `status: "running"`.